**Skills repository for a Claude Tag runbook**

A skills repository is a git repository that an Owner registers and attaches to a Slack channel in Claude Tag. A team can keep its runbook, the collection of settled answers used for triage, as a skill inside it, so that each change is reviewed as a pull request. Merging a pull request syncs the update to the organization automatically. Anyone in the channel can ask Claude to draft that pull request.